**Q: If Canva reports that the job succeeded, the design is good to show me, right? Or does canva-creator check more?**

It checks more. Anthropic's canva-creator skill, in the small-business plugin, has Claude look at each exported image and reject four things: a generic landscape with clouds and green hills (Canva's default placeholder), solid gray rectangles where a photo should be, lorem-ipsum or template-default text, and a subject that doesn't match the brief.

For a rejected candidate, Claude fixes the slot's `asset.id`, the ID of the uploaded photo, then regenerates, re-exports and re-verifies only that candidate. If the second attempt also fails, it asks you whether to skip the candidate, swap in a simpler template for it, or try once more with a different photo.